Managed Agents on Claude Platform does not offer per-message effort. That beta feature belongs to the Messages API, where a `role: "system"` message with `output_config.effort` changes the effort level for later turns of a conversation. A developer working with Managed Agents controls effort in a different place: the level for a session is set by overriding the agent's model settings.